Pausing under Resumable Messages (beta, Claude API, header `resumption-2026-10-08`) is limited for four kinds of request. They are requests with a strict tool, requests with an output format, some requests with `stop_sequences`, and requests to a model that can't continue an incomplete block. Each of these can pause only directly after a server tool call or a server tool result. For `stop_sequences` the limit covers some requests, not all of them.